**User attribution for Office agents in direct provider deployments**

User attribution in a direct provider deployment of Office agents (Amazon Bedrock, Google Vertex AI, or a gateway) is a three-step procedure applied to the OpenTelemetry spans in a custom collector. First, filter by `session.id` to isolate a session. Second, read `document.url` to see which file was involved. Third, correlate the session with your identity provider's logs. The procedure is needed because spans in this mode carry no Claude.ai user identity: `user.email` and `user.account_uuid` are missing.